**Comparison: two skills that deal with revocation in API Connections - Automations.app**

Revocation is the withdrawal of access that was granted earlier. Two skills in the API Connections - Automations.app plugin include it, and they approach it from different sides. The plugin is a Claude marketplace listing made by Automations.app and filed under Data and APIs. It holds the Verified developer tier, meaning that Anthropic has verified the identity of its developer.

| | `api-account-permission-planning` | `api-credential-lifecycle` |
|---|---|---|
| What it does | Designs authorization for API reports | Drafts a secure API credential lifecycle plan |
| Main subject | Workspace-to-account/property authorization | The API credential over time |
| Other topics | Multi-account selection | Encrypted storage, expiration, rotation and disconnect |
| Revocation element | Immediate revocation checks | Revocation verification |

The first skill, `api-account-permission-planning`, is about permissions. It works out how a workspace is authorized for accounts or properties and how a selection is made among several accounts, and it designs immediate revocation checks for API reports.

The second skill, `api-credential-lifecycle`, is about the credential, the secret that gives access to an API. Its plan covers storing the credential in encrypted form, its expiration, its rotation (replacement with a new one), disconnecting, and verifying a revocation.

A question about which accounts a workspace's report may draw on matches the permission planning skill. A question about how a credential is stored, rotated or retired matches the lifecycle skill.